**We have an Anthropic telemetry destination in metadata-only mode, yet Terraform still shows a byte limit on it. I figure the number is just stored and does nothing until we export content. Correct?**

Correct. According to the reference for the Anthropic Terraform provider's `anthropic_beta_telemetry_destinations` data source, a destination whose `traces.content_mode` is `metadata_only` keeps its `max_content_bytes` value. The limit applies only once `content_mode` is `content`.

`max_content_bytes` is the most bytes of content that one exported span can contain, where content means model prompts and responses, and tool inputs and outputs. With `content_mode` at `content`, the API shortens longer content to that size before it delivers the span.